**Can developers without admin rights get around central settings?**

Priya runs IT for a logistics software company. Nobody on her engineering team has administrator rights on their laptop, so she assumes the rules she sets centrally for their coding assistant can't be sidestepped.

That assumption doesn't hold for Claude Code in the terminal when it's managed from the Enterprise Admin Console. A developer doesn't need administrator access to bypass the console's settings. Priya should sort the bypasses by what limits them. Keys in the computer's managed settings limit some: `forceLoginOrgUUID` limits signing in with a personal Claude account, and `requiredMinimumVersion` limits old versions, though it shouldn't be set where Claude Desktop also runs on her provider. A key in the console's JSON, `allowManagedHooksOnly`, limits mods, which run code as the developer. Only controls outside Claude Code limit others, such as a developer's own proxy and certificate authority, or `claude mcp serve`.